A finance lecturer preparing a class on how investment firms train newcomers wants a real case of a firm building software to help its least experienced staff. He needs the firm, the tool, the technology and a date.

Bridgewater Associates, an asset management firm, fits. As of September 28, 2023, according to Anthropic, Bridgewater was using Claude on Amazon Bedrock to create an AI-enabled Investment Analyst Assistant to support junior members of its team. Amazon Bedrock is the fully managed service through which Amazon Web Services customers reach foundation models such as Claude. The lecturer should present the tool as a work in progress at that date, since Bridgewater's Aaron Linsky, CTO - AI/ML, called it "upcoming." Anthropic tied the project to making the analysts' work of testing hypotheses, often in code, more efficient and scalable.